The test run for a museum cataloguer's skill has finished, and he wants to see the verdict. He is unsure which file holds it and what he will find inside.

With the skill-creator plugin from anthropics/claude-plugins-official, the verdict is in `grading.json`, the output of the grader agent. It is located at `<run-dir>/grading.json`, in the directory of that run. The file has seven top-level fields. `expectations` holds the graded expectations with evidence, and `summary` gives aggregate pass/fail counts. `execution_metrics` covers tool usage and output size, while `timing` covers wall clock timing. `claims` lists extracted and verified claims from the output. `user_notes_summary` holds issues flagged by the executor. The last field, `eval_feedback`, is optional and contains improvement suggestions for the evals, so the cataloguer may find only six fields in his file.